**I've always reported weekly active users for Claude Enterprise. Is that still the number that matters now that we're scaling? And can the dashboard show hours saved?**

Keep tracking it, but as a Claude Enterprise deployment scales, the emphasis should move from activity metrics to business value, meaning the outcomes that leadership cares about. The two kinds of data come from different places. Adoption figures, such as active users, department penetration and feature usage, are tracked through the Admin dashboards and API. For productivity gains, such as hours saved and tasks augmented by Claude, Anthropic's administrator guide points to periodic user surveys. To report hours saved, plan on surveying your users.